**Scanning changed code after each write or edit in Claude Code**

To stop vulnerabilities before they reach a codebase, code can be scanned whenever a file is written or edited in Claude Code. Nobody has to start these scans by hand: a post-tool hook, which triggers once the write or edit is done, launches a scan of the code that changed. This hook is part of the Semgrep plugin, whose listing presents the arrangement as a continuous feedback loop for security that needs no manual intervention.